**Q: Did error handling get any additions in Rust SDK 0.2.0, or only removals?**

There were additions too. Version 0.2.0 of the Anthropic SDK for Rust, released on 2026-12-16, added two error codes, `organization_mcp_servers_disabled` and `organization_media_urls_disabled`. It gave `ConfigError` a `downcast_ref` method. It also changed the text of an API error to show the error type and details, so error messages you print or log look different from those in 0.1.0. The removal you may be thinking of came in the same release: `ErrorDetails` dropped its variants for error codes that come without data.